**Q: We have close to two thousand internal functions we'd like Claude to call. Has Anthropic published an example for working at that scale?**

Yes. The Claude Cookbook has a Python recipe called "Tool search with embeddings", published on November 24, 2025, that covers this case. It shows how to scale Claude applications to thousands of tools by using semantic embeddings for dynamic tool discovery. An embedding is a numeric vector that represents the meaning of a piece of text, so texts can be compared by meaning. Dynamic discovery means that Claude gets the tools relevant to the current task on demand, through one search tool named `tool_search`, and does not receive every definition upfront.